Aisha, a data engineer, added database connection details and an after-edit script to the top of an agent file in her Claude Code plugin. The agent loads, yet the database tools never appear and the script never runs.

Claude Code ignores four frontmatter fields in a plugin agent file: `permissionMode`, `hooks`, `mcpServers`, and `initialPrompt`. An agent file can't add hooks (actions that run automatically at lifecycle points) or MCP servers (sources of tools from external systems) on its own. Both belong at the plugin level.

Aisha moves the hook into `hooks/hooks.json` at the plugin root, under a top-level `"hooks"` key. She declares the server in `.mcp.json`, also at the plugin root:

```json
{
  "mcpServers": {
    "db": {
      "command": "node",
      "args": ["${CLAUDE_PLUGIN_ROOT}/server.js"]
    }
  }
}
```

Plugin hooks fire on their events once a session loads the plugin, so she narrows the hook's `matcher` to limit when it runs.